# The Google Sheets Plugin for Claude

The Claude marketplace lists a Google Sheets plugin, an add-on that connects Google Sheets to Claude. Its tagline is "Read, analyze, and update your spreadsheets," and those three verbs describe its scope: once connected, Claude can read what a user's spreadsheet contains, analyze it, and make changes to it.

## What Claude can do in a spreadsheet

The capabilities in the plugin's listing can be sorted into four groups.

| Kind of work | Listed capabilities |
|---|---|
| Reading | Looking up values |
| Analysis | Summarizing and analyzing data |
| Editing | Updating cells, writing formulas, and adding rows, columns, and tabs |
| Presentation | Building charts, filters, and formatting |

The connection therefore covers writing as well as reading. Claude can report on a spreadsheet's contents, and it can also change individual cells, extend the structure of the file, and alter how the data is displayed.

## What the listing says it is useful for

The marketplace listing names four uses for the Google Sheets plugin:

1. Analyzing survey results.
2. Keeping trackers and planning sheets up to date.
3. Pulling numbers into reports.
4. Asking questions about data in plain language.

These uses line up with different capabilities. Survey analysis and plain-language questions draw on looking up values and summarizing data. Maintaining a tracker or a planning sheet draws on updating cells and adding rows. Pulling numbers into a report starts with looking up the values that the report needs.